**HIPAA compliance and Access Transparency settings**

The HIPAA compliance setting and the Access Transparency setting are always included in the Claude Compliance API's effective organization settings response, `SettingRetrieveResponse`. Both report a compliance arrangement with Anthropic. That category is exempt from the usual rule under which a setting that an organization's administrators cannot change is left out of the list.